**Q: My MCP SEP pull request is open and the file still says 0000. Does a maintainer fix that at merge time?**

That step belongs to you, the author. SEP-1850, accepted on 2025-11-28, defined the pull request workflow for Model Context Protocol (MCP) proposals, known as SEPs, and in it `0000` is only a placeholder. After the pull request number is known, you amend the commit to make two changes.

First, rename the file in `seps/` to:

```
{PR-number}-{slug}.md
```

Second, update the header so that it carries both of these:

```
SEP-{PR-number}
PR: #{PR-number}
```

The SEP number is always the number of the pull request that introduces the file, so the file name and both header values use that same number.